**Q: What's "domain expertise specialization" in agent design?**

It is one of three kinds of specialization in Anthropic's January 23, 2026 article "Building multi-agent systems: When and how to use them." Some tasks benefit from deep domain context that would overwhelm a generalist agent. Instead of loading all of that context into one agent, you let specialized agents each carry the focused expertise relevant to their own responsibilities.

Anthropic gives two examples. A legal analysis agent might need extensive context about case law and regulatory frameworks. A medical research agent might need specialized knowledge about clinical trial methodology. The other two kinds in the article are tool set specialization and system prompt specialization.